**A Claude Enterprise project tag key has both `key` and `id`. I assumed the ID is what I pass everywhere. Correct?**

Not everywhere, since the two fields serve different Admin API requests in the project tags beta. The `key` field is the readable name, such as `cost_code`, and you send it when setting or removing a project's tags. The `id` field, such as `tkey_011CApj74oBi3YEPAowfXi4W`, is for adding a value to the tag key's list, as in this Python SDK call:

```python
import anthropic

client = anthropic.Anthropic()

tag_value = client.beta.organization.apps.project_tag_keys.values.create(
    "tkey_011CApj74oBi3YEPAowfXi4W",
    value="CC-4410",
)
```

Listing your tag keys returns both fields.